**Q: I manage legal operations but I'm not a lawyer. What happens if I try to lift a hold with the litigation-legal plugin in claude-for-legal?**

Before releasing, the legal-hold skill reads the `## Who's using this` section of the plugin's `CLAUDE.md`. If the role there is Non-lawyer, it asks whether you have reviewed the release with an attorney. A yes lets it proceed. Otherwise it generates a one-page brief to bring to one, covering:

- the matter status
- why release is proposed now
- related-claim, appeal and statute-of-limitations exposure
- custodian impact
- what could go wrong
- what to ask the attorney

It also points to your jurisdiction's professional regulator's referral service for finding a lawyer. The skill's rule is firm: "Do not send the release notice without an explicit yes."